# The `pptx` skill: scope and three ways of working

Anthropic's GitHub repository anthropics/skills holds skills, which are folders of instructions, scripts and resources that Claude loads to do better at specialized tasks. One of them, defined in `skills/pptx/SKILL.md`, handles PowerPoint files. It applies whenever a `.pptx` presentation or a `.potx` template is an input, an output or both. That covers creating decks, reading or extracting their text, editing them, combining or splitting slide files, and working with templates, layouts, speaker notes or comments. Its description says to trigger on the words "deck," "slides" or "presentation," or on a `.pptx` or `.potx` filename, no matter what the user plans to do with the content afterward.

The skill starts from the fact that a `.pptx` is a ZIP archive of XML files, and it chooses a method by task. A new deck is produced by writing a `pptxgenjs` script, built as a structured deck unless the user asks for a quick throwaway. An existing deck, or one built from a template, is unpacked, its `ppt/slides/slideN.xml` files are edited, and the folder is zipped again. Reading uses two helper scripts:

```
python scripts/slide_text.py deck.pptx
python scripts/thumbnail.py deck.pptx
```

The first prints markdown, one block per slide under a `<!-- Slide number: N -->` marker, containing the title, text, tables, chart data, picture alt text and speaker notes. For scatter and bubble charts it gives series names only. It accepts `.potx` files as well.

The second draws a labeled grid of all slides, which helps in picking template layouts, and it works only on `.pptx`. It takes an optional `prefix` argument that the skill says to supply, since the default value `thumbnails` overwrites the grids of any other deck processed in the same directory.